**"Join any room" in Zoom breakout rooms**

"Join any room" is one of the actions in the permissions table of the Zoom plugin's breakout rooms reference. The host of a Zoom meeting is allowed it. Co-hosts are marked as allowed with an asterisk, and the footnote reads: "Co-hosts can only join rooms assigned by host." Regular participants are marked as not allowed, so they cannot join any breakout room at will.